If a member's scheduled Claude Code routines are still running, or a computer remains linked to Cowork, after an admin has ended that member's sessions, this is expected on Claude Team and Enterprise plans. What does get cut off is every session on every device, along with the member's trusted devices, and any Claude Code or Claude Desktop session authorized for the organization requires a new sign-in on next use. That is the scope of the beta action "Sign out everywhere."